# Worked example: one Anthropic Interviewer session

Priya takes part in an Anthropic Interviewer session about how she works with AI. The steps below trace what the applicable privacy terms say about it.

**Step 1: Identify the policy.** An interview conducted as Anthropic research brings the Supplemental Anthropic Interviewer Privacy Policy into effect. The result would be the same had Priya joined an Anthropic research study or filled in a survey, because the supplement applies to participation in all three.

**Step 2: List what is collected.** Priya's answers are the responses she provides. Anthropic also collects any metadata associated with the study, her associated account data, and metadata about her participation, for instance timestamps and session identifiers. Taken together, these four categories are called Study Participation Data.

**Step 3: Check the permitted uses.** Anthropic may use Priya's Study Participation Data to conduct research and to improve its products and models. If she assumed that her answers would serve only the one study, the supplement says otherwise: its listed purposes include improving the Services and conducting research that includes model training.

**Step 4: Consider the rest of her account.** The interview data need not be analyzed in isolation. Anthropic may combine Study Participation Data with other data from Priya's account, and the purpose given for combining them is aggregated analysis.

The outcome is that Priya's session yields responses, metadata, and account data under one label, usable for research and for product and model improvement, and combinable with her other account data for aggregated analysis.